**`yq` for plugin settings frontmatter**

`yq`, installed with `brew install yq`, is the alternative that plugin-dev's plugin-settings parsing guide offers for complex YAML in a Claude Code plugin's `.claude/plugin-name.local.md` file. The extracted frontmatter is piped to `yq '.enabled'` to read one field. For a list, `yq -o json '.list_field'` produces JSON, and `jq -r '.[]'` iterates over the items.

```bash
FRONTMATTER=$(sed -n '/^---$/,/^---$/{ /^---$/d; p; }' "$FILE")
ENABLED=$(echo "$FRONTMATTER" | yq '.enabled')
LIST=$(echo "$FRONTMATTER" | yq -o json '.list_field')

echo "$LIST" | jq -r '.[]' | while read -r item; do
  echo "Item: $item"
done
```